**Reviewing a teammate's Claude desktop driver. Does it matter whether the parent `close()` runs before or after our own cleanup?**

It matters, and the parent goes first. When a subclass of `BetaAbstractComputerToolset20260801` (the beta computer toolset class in the Anthropic Python and TypeScript SDKs) overrides `close()`, it should call the superclass's `close()` before anything else, so that no tool call is still using the desktop when the connection to it shuts. Close your own display connection only after that.

Python:

```python
def close(self) -> None:
    super().close()
    self.display.close()
```

TypeScript, where the parent call is awaited:

```typescript
override async close(): Promise<void> {
  await super.close();
  await this.display.close();
}
```

In both snippets, `display` is the driver's own wrapper around whatever controls the desktop, such as a VNC client.